**Q: Give me a short list: which values in Claude app eval output should make me suspicious?**

Four patterns almost never come from a real measurement:

- `cost_usd` showing `$0.00`
- `latency_s` showing `0.0`
- an empty `usage`
- a metric holding one flat, constant value across all cases

The last one is easy to miss, because the value may be nonzero and look reasonable on any single row. Compare rows to catch it. These patterns usually point to a fault in the runner (the script that executes the cases and records results): a field-name mismatch, a silent lookup failure, or a default that covered up an exception. Check for all four before showing any number from the run.